Before promising a rollout date, Kenji, who runs IT for an architecture practice, wants a checklist showing whether the company can put a managed Claude app on staff iPhones and iPads. Some site supervisors carry older iPads, and a few recent hires haven't been given all their Microsoft licenses.

The product he is evaluating is Claude for Intune, the managed version of Claude for iOS. Its basic prerequisites include these:

- The organization has an Enterprise plan.
- The organization uses Microsoft Intune, and the person doing the setup has access to the Microsoft Intune admin center.
- Devices run iOS or iPadOS 18.0 or later.
- Each employee who will use the app has a Microsoft Intune license.

Kenji therefore checks the operating system version on the supervisors' iPads and confirms that every planned user, including the new hires, holds an Intune license.